**Inline visualizations** was a setting added under **Config > Product availability** in Claude for Government release 2026.12.09.1, off by default. It let Claude draw charts, diagrams, and question forms, though Claude Desktop 18.57950 and earlier versions don't draw them. Release 2026.12.16.1 widened the setting to also cover the charts that Claude draws in Code on macOS and Linux, starting with Claude Desktop 19.28495.0.